To collect every published release of Anthropic's list, a junior developer, Aiyana, tried sending `page=2`, then `page=3`, the way she would on a numbered web listing. Her reviewer flagged the loop.

The Claude API's List Eligibility Lists endpoint (`GET /v1/user_profiles/eligibility_lists`, in beta and limited to platforms Anthropic has approved for it) pages with a cursor, a string the server hands back to mark where the next batch begins. The first request omits `page` entirely. Each response carries `next_page`, and that value goes into `page` on the following request. A `null` in `next_page` means no eligibility list versions remain.

```bash
curl -G https://api.anthropic.com/v1/user_profiles/eligibility_lists \
    -H 'anthropic-version: 2026-10-21' \
    -H 'anthropic-beta: platform-efs-attestation-2026-11-05' \
    -H "Authorization: Bearer $ANTHROPIC_API_KEY" \
    -d 'policy=efs_edc_20261119' \
    -d "page=$NEXT_PAGE"
```

Here `$NEXT_PAGE` is her own variable holding the previous response's `next_page`.